**Q: We've run tool-heavy agents for a while and are evaluating SDK compaction. For work that's already finished, does the summary keep the drafted replies and tool output, or something shorter?**

Something much shorter, judging by the Claude Cookbook tutorial "Automatic context compaction" (November 24, 2025). It enabled SDK-based compaction, which replaces conversation history with a summary, through `compaction_control` on the beta `client.beta.messages.tool_runner` in the Anthropic Python SDK (0.74.1 or later).

Each finished support ticket shrank to a brief record: issue, category, priority, team, status and a one-line description of the response. TICKET-1, for example, was listed as a locked account, category account, priority high, team account-services, status resolved, plus a line noting guidance on the spam folder, link expiration and requesting a new unlock link. The full tool results and drafted response text were not kept.

With Opus 4.6, server-side compaction is recommended.